**Q: What do "two-legged" and "three-legged" mean for Zoom OAuth, and which flows are which?**

The terms describe whether a user takes part in granting access. In a two-legged flow no user is involved and the app acts on its own. In a three-legged flow a user authorizes the app. The Zoom plugin, a partner-built Claude plugin in the anthropics/knowledge-work-plugins repository, sorts Zoom's four flows this way in its OAuth guide:

| Type | User involved? | Flows |
|---|---|---|
| Two-legged | No | Server-to-Server (S2S) OAuth, Chatbot |
| Three-legged | Yes | User OAuth, Device Flow |

Device Flow counts as three-legged even though it serves devices without a browser, because a user still authorizes the app.